Claude's in-line interactive charts, diagrams and visualizations were available on all plan types when Anthropic announced them, in beta, for Claude's chat conversations on March 12, 2026. Anthropic later added an update dated April 22, 2026, which said that the feature was now available in Claude Cowork as well, on all paid plans.